Spring.new, a platform that turns natural language prompts into custom business applications using Claude on Google Cloud's Vertex AI, achieves 95-99% time savings on R&D projects, according to Anthropic's customer story. The story lists another key result with Claude beside that figure: Spring.new enables business users to build production-ready tools independently.